**Working out tokens per request**

An average of tokens per call couldn't be derived from Claude's legacy usage report, which had no request counts. The Usage and Cost Analytics API (beta) puts both needed numbers on its usage rows. A per-model calculation has to allow for rows that name no model, because code execution, excluded from the legacy report, now shows up with `model: null`. The two added fields are `total_tokens` and `requests`.